**How a new member is seated in Claude for Government**

A new member who signs in and receives no seat may have met a full seat tier; in that case directory sync (SCIM) also won't add or re-enable them. Which tier matters depends on group membership. Since release 2026.11.05.1, someone already synced by the directory under that email has group mappings applied at first sign-in. Someone in no mapped group begins on the Anthropic-managed tier that has a particular option on, or goes without a seat. That option, added in the same Claude for Government release, is **New members start here**.